**Q: My Claude app feels slow, and the bill is climbing too. Does the Claude API skill have anything for speed, or is it only about cost?**

It has a workflow for each. The subcommand `/claude-api latency-optimize` targets the time per completed task, meaning the wait that your application's users actually feel. You can add your request after it, such as a path, a change to try, a target or a question:

```
/claude-api latency-optimize find what you can
```

Spend belongs to the sibling workflow, `cost-optimize`. Since you care about both, compare results on seconds and dollars together, with a column for each in every comparison table. The latency workflow also reports quality beside those numbers, and where a result depends on paying more, it shows what the changes that add no cost achieve on their own.